The materiality filter and column classifications in Anthropic's `diligence-grid` managed-agent template apply heuristics, not legal judgment, according to its README. A contract that the schema calls immaterial may be the one that kills the deal, and a cell marked "answered" is still wrong if the extractor worker misread the clause. For that reason, the README says reviewer time scales with `unclear` + `needs_review` + `answered` cells, not only with the flagged ones.